**Since enabling tracing on both sides, my request count looks doubled. Am I calling Claude twice per message?**

Probably not. A single request yields an Anthropic SDK span from your application and a Claude API span, and the two have identical names. Compare the span kind or the `service.name` value to see which is which, and filter on one of them when counting.

A second cause is worth ruling out: another library in your app may also be tracing the Anthropic SDK. In that case, disable one of the two. To switch off the SDK's own OpenTelemetry spans for a particular client in Python:

```python
from anthropic import Anthropic

quiet_client = Anthropic(open_telemetry=False)
```

Setting `ANTHROPIC_OPEN_TELEMETRY=false` in the environment also turns the SDK's spans off.